**Must I rewrite the ID before calling a project endpoint?**

*Some project IDs begin with `chan_`. I assume the Compliance API only takes `claude_proj_` IDs in the URL, so do I swap the prefix first?*

Send the ID exactly as you received it. In the Compliance API for Claude Enterprise, `chan_` begins the ID of a project in the new projects experience, and `claude_proj_` begins the ID of a classic project. The chat, file, and project endpoints that read a project by ID accept either form, so no conversion is needed. Treat project IDs as opaque strings: store them and pass them back without parsing the prefix. When your logic depends on which kind of project it is, read the `is_coordinated` field, which is `true` for the new projects experience and `false` for classic.